An operations manager at a law firm tracks plugin adoption by team. After one team was dissolved, its history in her spreadsheet landed under a blank label, because she had keyed rows on display names.

Her data comes from Get Plugin Usage in the Claude API (`GET /v1/organizations/analytics/plugins`, `read:analytics` scope) with `group_by[]=rbac_group_id`, which breaks usage out per RBAC group. Only with that grouping do rows include `rbac_group_id`, the tagged group identifier of the form `rbac_group_...`, spelled as in the spend-limits API. Beside it, `rbac_group_name` gives the display name when name resolution is available. That name is null if the group has been deleted or could not be resolved, so `rbac_group_id` is the stable key to store.

Grouped rows can sum above organization totals, since a user counts toward every group held during each covered UTC day.